Instructions on a Claude Tag Bundle exist as one shared text. A Bundle is a named set of access that is attached to Slack channels or workspaces, and an edit to its instructions applies to all of those places, with no separate copy per attachment. Timing matters too: the revised text goes only to sessions that start after the update. The Claude Tag API, which makes such edits, is in beta for Claude Enterprise organizations only.